# Code review: a smoke test that uses `--server-card`

A pull request adds this MCP Inspector CLI step, which connects from a Server Card (the JSON document describing a remote MCP server's URL and headers). The card leaves `X-Api-Key` open and has a `{region}` template in its URL.

```bash
mcp-inspector --cli --server-card https://example.com/mcp/server-card \
  --server-url https://example.com/mcp \
  --card-var "X-Api-Key=$API_KEY" --method tools/list
```

**Remove `--server-url`.** The card's remote takes the place of `--server-url` and of the positional target, so `--server-card` can't appear with either. It is equally incompatible with `--server`, `--config`, `--catalog`, and the methods that make no connection, `servers/*` and `server-card/check`.

**Move the key to `--header`.** Headers the card leaves open are filled by `--header`, with case-insensitive name matching. `--card-var` is for URL `{var}` templates and for variables inside headers the card fixes. A `--card-var` the remote doesn't declare fails the run with exit `1`.

**Supply `region`.** A required input that is absent also exits `1`, and the error names every missing input along with the flag that provides it. A value outside the card's `choices` fails in the same way.

```bash
mcp-inspector --cli --server-card https://example.com/mcp/server-card \
  --header "X-Api-Key: $API_KEY" --card-var region=eu --method tools/list
```

**On secrets in errors.** Values the card declares secret appear as `********` in these input errors and in the error envelope of any later failure, including a secret that sits in the URL path.

**On adding headers later.** An undeclared `--header` is still sent. Reusing the name of a header the card fixes overrides it, and its template variables are no longer requested.